**Q: I figured `AnthropicReadOnlyAccess` on Claude Platform on AWS just shows memory store metadata. Can those users read the memories too?**

Yes, they can. The `aws-external-anthropic:GetMemoryStore` IAM action authorizes reading a store's metadata, all of its memories, and the memory version history. Its routes are:

```text
GET /v1/memory_stores/{id}
GET /v1/memory_stores/{id}/memories
GET /v1/memory_stores/{id}/memories/{id}
GET /v1/memory_stores/{id}/memory_versions
GET /v1/memory_stores/{id}/memory_versions/{id}
```

`AnthropicReadOnlyAccess` has a `Get*` wildcard that includes this action. The `Get*` wildcards in two other managed policies, `AnthropicInferenceAccess` and `AnthropicLimitedAccess`, include it as well. Attaching any of the three therefore grants reads of memory contents and version history along with the store's metadata.